**A "signed off" checkmark from the `attestation` field**

*Our viewer shows a tick when a Security posture control has an attestation object and a cross when it's `null`. Seems straightforward, but is it accurate?*

Both symbols can be wrong. In Compliance API Security posture results, `attestation` can hold an attestation that isn't in effect: the example `oauth_conditional_access` control has one with `state` `review_due` while its status is `not_attested`. Your tick would overstate that case. The cross can mislead too, because `null` doesn't prove that nobody attested. The field is `null` while `status` is `descriptive`, `not_applicable`, or `not_evaluated`, and in some other cases. Read the attestation's `state` and the control's `status` before drawing a tick, and caption `null` as "none shown".